A blank `values.yaml` is open on the screen of an engineer at a 3D-printing bureau. She wants Claude to check print-queue status through an MCP server in her Kubernetes cluster, and she has been guessing at setting names.

Guessing is unnecessary. MCP tunnels on Claude Platform, a research preview that requires requesting access, come with an Anthropic Helm chart published at `oci://us-docker.pkg.dev/anthropic-public-registry/charts/mcp-tunnel`. The chart installs the tunnel stack as a single Deployment and attaches it to a tunnel. Helm can write out the chart's defaults:

```bash
helm show values \
  oci://us-docker.pkg.dev/anthropic-public-registry/charts/mcp-tunnel \
  --version 2.1.0 > values.yaml
```

She edits that file rather than starting from nothing. For programmatic access, she fills in the `api.wif.*` keys and adds her print-queue server under `gateway.config.routes`.